A developer may already have an API key, an auth token, output from `apiKeyHelper`, or a claude.ai login on their machine. None of these reaches the organization's LLM gateway when the Claude Code session is using company sign-in, because the sign-in's own token is the single credential passed along. Company sign-in is configured by an administrator through the managed key `inferenceIdpOidc`, available in Claude Code v2.1.347 or later.